**I use a saved SSH environment in the Claude Desktop Code tab and keep forgetting to switch on isolation for new sessions. Is there a way to make it stick?**

Yes. **Worktree** can be the default for a saved environment, whether that environment is local or SSH. Set it while creating the environment, or edit the existing one and set it there.

**Worktree** is the option that runs a session in its own Git worktree, an isolated copy of the project, so it applies to projects that are Git repositories. It is otherwise off by default, with Claude working in the project folder itself. The environment default is also how you enable it when the prompt box is in the middle of the window and the saved environment hides the **Runs on** menu.